"Anthropic Education Report: How educators use Claude" presents research on 74,000 educator conversations. It shows how faculty use Claude in three areas: teaching, research, and building learning tools. The report is one of four Anthropic Education Reports that Claude Academy includes in its "Collaborating with AI" collection.